**Sizing worksheet for Claude API output**

Fill this in before choosing a model and a `max_tokens` value.

**Line A: expected thinking tokens per request.** If A is above roughly 32,000, plan on batch processing. Thinking adds response time, and a request that thinks this long risks timeouts and connection limits.

**Line B: expected text tokens per request.**

**Line C: A + B.** `max_tokens` must cover C, because thinking and text draw on the same allowance. It is the hard limit on output, and Claude doesn't write past it.

**Line D: compare C with the model's maximum.**

| C is at most | Models that fit |
| --- | --- |
| 64K | Claude Opus 4.5 and Haiku 4.5 (the extended output batches beta is unavailable), plus all models below |
| 128K | Claude Opus 5.6, Sonnet 5.6 and Mythos Preview (beta unavailable); Claude Fable 5.2, 5.1, 5 and Mythos 5.2, 5.1, 5 (no beta ceiling listed); the models in the next row |
| 300K | Only in batches with the extended output beta: Claude Opus 5.5, 5, 4.8, 4.7, 4.6, Sonnet 5.5, 5, 4.6 and Haiku 5.5, whose ordinary maximum is 128K |

**Line E: is this a tool loop?** If so, remember that each request in the loop gets its own `max_tokens`. To set a target for the entire agent loop, use a task budget.

*Filled-in sample:* A = 50,000, B = 120,000, C = 170,000. The job belongs in a batch with the extended output beta, on a model such as Claude Sonnet 5.5. Claude Sonnet 5.6 can't hold it.